Deleting a signature from remote session metadata is a call that can fail, and a single Claude session can idle twice with events whose ids differ. Either case could let a second post slip into a Linear issue if deletion were the only safeguard. Anthropic's Linear bridge quickstart for Claude Managed Agents handles both locally: it keeps a list of delivered sessions in memory, and immediately after verifying the `linear_route_sig` route signature it acquires a lock for that session.